The `content` object is the top-level key of every Zoom Team Chat chatbot message, according to the Message Card Components Reference in the Zoom plugin of Anthropic's knowledge-work-plugins repository. It has two parts. The `head` is an optional header whose `text` is the title and whose `sub_head` object carries a subtitle in its own `text` field. The `body` is an array of components, and each component states its kind in a `type` field.

```javascript
{
  "content": {
    "head": {          // Optional header
      "text": "Title",
      "sub_head": { "text": "Subtitle" }
    },
    "body": [          // Array of components
      { "type": "message", "text": "Content" },
      { "type": "actions", "items": [...] }
      // ... more components
    ]
  }
}
```